"Model Context Protocol a Series of LF Projects, LLC" is the name under which the Model Context Protocol (MCP) project has been established. The policies that apply to MCP and to its participants are published at https://www.lfprojects.org/policies/, and they include guidelines on the usage of trademarks. A governance change that is approved under MCP's governance document must also be approved by LF Projects, LLC.